When is content actually removed from a Claude conversation that uses server-side clearing? In real time, with the edit applied before the prompt reaches Claude. This holds whether the removed material is a tool use or a thinking block. The real-time note appears in the data handling terms next to the zero data retention status, which reads eligible with restrictions on Covered Models. Both kinds of removal, tool use clearing and thinking clearing, belong to context editing, a beta feature used through `/v1/messages` with `context_management`.